Before pointing any workspace at the encryption key that his company controls, a developer of a knitting-pattern generator wants the platform to check that key. He searches the `ant` command-line tool for a matching subcommand and finds nothing to put in his shell script.

The Admin API handles this through its external keys resource for CMEK, customer-managed encryption keys. The resource has two methods in the Python SDK:

- `client.beta.organization.external_keys.create`
- `client.beta.organization.external_keys.validate`

The `validate` method is the check he is after. The Admin API lists no `ant` CLI command for external keys, so this step goes through an SDK (releases from August 26, 2026 on) or through REST at `/v1/organizations/external_keys` on `https://api.anthropic.com`. A curl request needs an `anthropic-version` header, such as `2026-10-21`. Attaching the key to a workspace is a different call, `client.beta.organization.workspaces.update("<workspace-id>", external_key_id="ekey_...")`.